The earnings-preview-single skill, part of the S&P Global partner plugin in the GitHub repository anthropics/financial-services, produces an equity research earnings preview for one company as a self-contained HTML file of 4-5 pages. Its report is split into two halves that are meant to stay tightly integrated: narrative occupies pages 1-2, and figures (charts and tables) occupy pages 3-5. After these comes an appendix on data sources and calculations, which the skill marks as mandatory and not to be skipped or abbreviated.